**Designing my database table for Claude Linked billing. There's an ID I'm meant to get along with the tokens. What does it point to, and when do I receive it?**

That is the connection ID. In Linked billing, which runs on the Claude Platform OAuth beta, a connection is the record that ties a customer's Claude organization to one of your user profiles. You receive its ID when you link the customer: the code exchange returns the connection ID together with that customer's OAuth tokens. One caution for your table design is that the tokens and their expiry times belong in a secret store readable only by the service that refreshes them.